Five ways of tailoring Claude Code each get their own lesson on Claude Academy. In order, they are the CLAUDE.md file, subagents, Skills, MCP and hooks. A learner who wants to study any of these topics can find all five in one place: the part of the Claude Code 101 course called "Customizing Claude Code".